Ji-woo opens claude.ai/code and sees two sessions that look the same. In one, Claude can reach the database tool she set up on her laptop; in the other it can't, and she doesn't see why.

Two Claude Code features share the claude.ai/code interface, and they differ in where the session runs. Remote Control executes on her own machine, with the browser acting as a window into that local session, so her local MCP servers, tools, and project configuration stay available. A cloud session executes on cloud infrastructure, which is Anthropic-managed by default, so it doesn't run on her laptop.

The session with the database tool is the Remote Control one. To get another like it, Ji-woo runs `claude remote-control` or `/remote-control` on her laptop, and keeps the computer on and the `claude` process running.